# What a Claude Console Workspace does and doesn't guarantee for batches

Suppose several services submit batched Claude requests within one Workspace of the Claude Console. A request running in that Workspace can see all the batches created there, results included, because the Workspace is the scope of a batch. The spend limit configured for the Workspace is not an exact ceiling for this traffic: batches run concurrently and at high throughput, so they might end up a little above it. Both points hold for the Message Batches API.